**A teammate says our Claude API federation rule should include that long number from the Google token as well as the account's address. It seems redundant. What does the number buy us?**

Your teammate is right. A Workload Identity Federation rule for Google Cloud should match both claims. The `email` claim is the readable service account address. The long number is the `sub` claim, the service account's numeric unique ID, and Google never reuses it.

That matters if someone deletes the service account and later creates a new one with the same email. The address would be the same, but the pinned `sub` protects the rule. Put the full ID in `claims.sub`, and never use `subject_prefix` for Google tokens, because a trailing `*` matches arbitrary service accounts across every Google Cloud project.